A host that a Slack channel's environment doesn't allow can still be open to Claude through an AWS or Google Cloud connection in Claude Tag's federated agent access. To find the cause, review the **Allowed hosts** column of the **Cloud roles** table for every connection, then open the **Edit connection** dialog to replace any entry that covers the provider's whole domain. The entries to look for are the provider-wide wildcards `*.amazonaws.com` and `*.googleapis.com`.